**My new MCP server's IP isn't in a private range. I'll just append it to `upstream.allowed_ips` on our Claude Enterprise tunnel proxy and the defaults stay, right?**

The defaults do not stay. Out of the box, the proxy allows the RFC 1918 private ranges, but a list in `upstream.allowed_ips` replaces that default entirely. A list holding only the new server's range leaves out the private addresses of your other servers, because all routes share the proxy settings.

Write the list with the narrowest range that covers the new address, plus the ranges your other servers use. The setting belongs under `gateway.config` in chart values, or in `config/mcp-proxy.yaml` on Docker Compose. Read the dot as nesting, with `allowed_ips` under `upstream`, and reuse any `upstream` key already present.